Viktor administers Claude Code for an engineering department. A developer reports `Command-sourced plugins are disabled by your organization's managed settings`, along with `The plugin was not installed or updated and its command was not run.` Viktor checks the managed settings and finds no `disableCommandPluginSources` entry at all.

He does find `allowManagedHooksOnly`, and that accounts for the refusal. When `disableCommandPluginSources` is unset, setting `allowManagedHooksOnly` alone has the same effect: Claude Code won't run the command a marketplace declares to produce a plugin. Plugins with a `command` source, the type built by such a command, can then be neither installed nor updated.

With the cause identified, Viktor and the developer look at whether the plugin can be published from a source type that the policy allows.